Using his own developer key, an engineer at a dental-supply distributor lists the stored tool credentials ahead of a server downgrade. He sees four and wonders whether other teams hold more that his key can't read.

His deployment is self-hosted Claude Managed Agents with workload authorization grants (beta), which get an OAuth access token for each agent. Each grant-based connection to an MCP server relies on a `wag` credential stored in a vault. Before rolling back an upgrade, the operator saves the API's record of each active `wag` credential. The caller that does this must be able to read every vault, such as an `admin`, so he switches to one.

The record matters because a restore can remove a `wag` credential. On a release with grants, missing or changed credentials get replaced afterward. The full steps are in the documentation in the archive of the release he is leaving.